**Can I tie a plugin version back to the credential that uploaded it without searching event history?**

Yes. In the Claude Enterprise Plugins API, read `created_by` on the version. When an API key creates a plugin or a version, that field holds an `api_actor` with the key's `apikey_` ID. It's the same actor that the Compliance API Activity Feed attributes the write to, so you can match the resource to its events by that ID.

```
GET /v1/organizations/plugins/{plugin_id}/versions/{version}
```

Plugins carry the field too, and you can read it with `GET /v1/organizations/plugins/{plugin_id}`. Write your code to accept an empty value there: a plugin's `created_by` is `null` when no creator is recorded.